Rui wrote a program that feeds JSON messages to Claude Code through a pipe. A bug in his serializer dropped the line break after each message, so everything arrived as one endless line. During a long run, Claude Code failed with this error:

```
Error: stream-json input carried over 256M characters with no newline
```

Stream-json is the input format his program uses. Claude Code fails with this error when stream-json input runs past 256M characters without a newline. The message is about a stretch of input that has no newline in it, so the place to look is the program writing the stream. Rui restores the missing newline in his serializer. He also checks that no single line his program writes comes near 256M characters, since one line over that size would trigger the same failure.